During a quarterly cleanup, an engineer at a fitness coaching app lists AWS KMS keys that look unused and marks them for deletion. One has the alias `anthropic-cmek`. She assumes that if something breaks, Anthropic support could restore it.

That key is the customer-managed encryption key (CMEK) attached to the team's workspace on Claude Platform on AWS. If an attached key is deleted, Anthropic can't recover the data the key protects. Switching the workspace to another key first isn't possible either, because an attached key can't be removed or replaced.

The key therefore belongs off the deletion list. To check whether a key is in use, look at CloudTrail, which records calls to the key once it has taken effect on a workspace.